**Q: Does the "Why This Study Now" paragraph in the clinical-trial-protocol skill also explain how the results will change practice? I assumed it did.**

No, that goes in the separate study impact paragraph. Both are parts of the Study Rationale (Section 2.1) in the clinical-trial-protocol skill of Anthropic's healthcare plugin.

"Why This Study Now" is about timing. It cites recent developments, such as a newly available intervention, new understanding of the disease or recent FDA guidance. It also cites preliminary evidence: preclinical data, pilot studies and similar trials from the skill's Step 1 research.

The study impact paragraph looks forward. It explains what the study will contribute to the field, how the results will inform clinical practice or regulatory decisions, and what future research they will enable.